A chemistry lab's reaction planner works for quick lookups, but on long multi-step syntheses the connection drops before any answer text shows up. The developer added automatic retries, which fail at the same point.

The planner streams from the Claude API, and the stream is timing out while Claude thinks, meaning while it reasons before writing the answer. The timer involved belongs to the developer's own HTTP client or to a proxy in between.

There are two remedies. One is to reset that client's or proxy's timer on every event in the stream, whatever kind of event it is. The other is to raise the timeout. The lab's developer finds out which of the two components closes the connection and applies one of these changes there.